What does Cloudflare see when Claude Platform reaches a private Model Context Protocol (MCP) server through an MCP tunnel (research preview)? It receives connection metadata, but request and response payloads are closed to it. There is no unencrypted period either, since Anthropic makes no connection until a certificate authority (CA) certificate has been registered. The protection comes from your proxy ending the encryption with a certificate that nobody else holds, the layer known as inner TLS.